**Creating and expiring a silence in Grafana**

Silencing alerts needs a list of `matchers`, each with `name`, `value`, `isRegex` and `isEqual`, plus `startsAt` and `endsAt` in RFC-3339 format, `createdBy` and `comment`. That body is posted to `/api/alertmanager/{am}/api/v2/silences`, the same plural path that lists silences on `GET`. Expiring or fetching a single silence switches to the singular form, `GET/DELETE /api/alertmanager/{am}/api/v2/silence/{id}`. In both, `{am}` stands for `grafana` or the UID of an external Alertmanager datasource, as Anthropic's grafana-api skill in claude-tag-plugins documents.